# Design note: separating the task from the transcript in a Claude request

The Claude Cookbook notebook that pairs Deepgram transcription with Claude (published April 10, 2024) produces its interview questions with one request through the Anthropic Python SDK. In the code below, `client` is an `anthropic.Anthropic` client and `message_text` is the transcript of an audio file.

```python
formatted_messages = [{"role": "user", "content": message_text}]

response = client.messages.create(
    model="claude-opus-5-5",
    max_tokens=1000,
    system="Your task is to generate a series of thoughtful, open-ended questions for an interview based on the given context. The questions should be designed to elicit insightful and detailed responses from the interviewee, allowing them to showcase their knowledge, experience, and critical thinking skills. Avoid yes/no questions or those with obvious answers. Instead, focus on questions that encourage reflection, self-assessment, and the sharing of specific examples or anecdotes.",
    messages=formatted_messages,
)
```

**Where each input goes.** The system prompt, which is the text passed in `system`, describes the task. The `messages` list holds a single user message whose content is the full transcript. When the prompt says "the given context", it means that transcript.

**What the prompt asks for.** The questions should be thoughtful and open-ended. Their purpose is to draw out detailed, insightful answers in which the interviewee can display what they know, what they have experienced and how critically they think.

**What the prompt rules out.** Two kinds of question are excluded: those answerable with yes or no, and those whose answers are obvious. The prompt pairs that exclusion with a replacement, steering toward questions that invite reflection, self-assessment, and concrete examples or anecdotes.

**The remaining settings.** The model is `claude-opus-5-5` and `max_tokens` is `1000`.